Before promising a per-team Claude spend breakdown, a developer at a sailing-equipment wholesaler wants to know whether the company's account supports one. The plan is to split cost by claude.ai project and by the budget label on each project, known as a project tag.

Eligibility has two parts. The organization must be a Claude Enterprise organization, and it must have access to project tags. Only then can Usage and Cost Analytics API reports be grouped by project or by project tag. Both groupings are in beta, under the beta header `analytics-usage-cost-2026-08-24`.

The request also needs an Analytics API key with the `read:analytics` scope, which the primary owner creates; a parent organization's key can't report by project tag. If the wholesaler turns out to run a Claude Console organization, the same API breaks cost down by workspace instead.